**What to drop and what to fill in when rebuilding an event**

An Access Transparency event from the Claude Compliance API's Activity Feed can contain more keys than its entry in the beta transparency log, and it can also lack some. Extra keys such as `transparency_log_leaf_index` and `workspace_uuid` are left out because they are not in the leaf version, the fixed field set of the entry. A missing key that the version demands is written with the value `null`, as is one served as `null`, while `""` must not be converted to `null`. Keys filled in this way are the version's required fields.